Agents that read web content, process documents or take in any other untrusted input are singled out in Anthropic's Zero Trust guide for AI agents. An identity boundary still leaves a compromised agent with things it can reach inside that boundary, and the guide names a control that constrains this reach. That control is sandboxed execution, which the guide describes as "table stakes for any agent handling untrusted input" and as a requirement for such agents, not an aspiration.